Every time his web app misbehaves, Daniel opens the browser's developer tools, copies the console output, switches to VS Code, and pastes it into his chat with Claude. The round trip eats his afternoon.

The Claude Code VS Code extension can hand that work to Claude, which is able to use his Chrome browser to test a web app or read console logs. First Daniel checks the Claude in Chrome prerequisites. Then, in the prompt box at the bottom of the chat panel, he types `@browser` followed by the task in plain words:

```text
@browser go to localhost:3000 and check the console for errors
```

He swaps in his own app's address. Claude opens new tabs for browser tasks, and Daniel can type `/chrome` to check or manage the connection to Chrome.